Anthropic's Python example for logging users in with Claude is running on a meal-kit subscription site, and its developer is about to call the work finished because the function returns a token.

One step remains. In Sign in with Claude, a Beta Service whose endpoints, parameters and behavior can change, the example code does not validate the ID token, so the app has to. The ID token is a JSON Web Token (JWT): facts about the user, called claims, that Anthropic signs.

The back end verifies the signature with a JWT library and then rejects the token unless all four of these hold:

- `iss` is `https://identity.anthropic.com/users`.
- `aud` is the site's client ID.
- `exp` is in the future.
- `nonce` matches the random value that the back end stored when this sign-in started.

Only after that should the site use the token's claims to look up a subscriber.